Claude Managed Agents is an offering on the Claude Platform that takes over the groundwork of building AI agents. Anthropic's description of a Code w/ Claude 2026 session names four parts of that groundwork: secure infrastructure, state management, permissioning, and reworking agent loops for every model upgrade. According to Anthropic, building agents used to mean spending development cycles on each of these, and Managed Agents now handles that layer for developers.